A graduate student in soil chemistry found database files holding her old research conversations, and she is afraid of damaging them by opening them herself. They come from the standalone Claude Science app, which has closed. If she can't add the chats at claude.ai/move-claude-science and is allowed to use Claude Code with them, Claude Code can export them from copies. She fully quits the app, starts Claude Code on the same computer, and pastes this prompt:

```text
Export all my Claude Science app chats from the operon-cli.db files in ~/.claude-science/orgs, and in the data_dir of ~/.claude-science/config.toml if it has one, to Markdown in a new folder, and copy my saved files there under the names they have in the app, if my disk has room for them. Work from copies, including any -wal files, and don't change the originals. On Windows, you can read them with the built-in winsqlite3.dll.
```

If she started the app with `--data-dir` or `--config`, she adds her data folder's path.